Kenji can't see why his localization pipeline is rejected. The coordinating agent's model supports working on while tool calls run, and the job he is testing uses only the French and German translators. Still, creating the Claude Managed Agents session with `async_tools={"type": "enabled"}` returns a 400 with `error.details.error_code: "async_tools_unsupported"`.

The support check for async tools is wider than the agents that actually run. The API checks:

- the agent's model, after any overrides
- the model of each predefined agent that the agent lists, even one the session never starts

It doesn't check the advisor's model.

Kenji should look at any model override and at every listed agent, including the subtitle agent that this job never calls. The same error also appears when async tools aren't offered to the caller or for the session's configuration. Creating the session again without the field is the fallback.